**Q: Who's allowed to pause an agent on our self-hosted Claude Managed Agents server? Can anyone on the team with a login do it?**

A login alone isn't what the request calls for. Pausing needs the single sign-on token of an administrator or of the person who created the agent.

The alternative credential is the server API key. Use it in place of a token if your server has no single sign-on, or if you can't get a token. Be aware that your single sign-on settings can refuse the server API key, so on a server with single sign-on the key might not work. In that case, you need a token from an administrator or the agent's creator.